`Invalid redirect` is one of the common OAuth errors listed in the Team Chat OAuth setup example of the partner-built Zoom plugin (anthropics/knowledge-work-plugins repository). According to that example, it signals a redirect URL mismatch: the URL used in the code exchange differs from the one in the app's Zoom Marketplace configuration. The code exchange is the server-side POST to `https://zoom.us/oauth/token`, where the URL is sent as `redirect_uri`.